An undergraduate, Mei, has found a promising paper for her psychology essay but is unsure whether to rely on it. Her tutor told her to check who wrote it, where and when it was published, and how often others have cited it. She also needs enough information to build her reference list.

With the Consensus connector for Claude, which links Claude to peer-reviewed scientific literature, Mei can review paper details such as the authors, journal, year, citation count, abstract, and DOI when available. A DOI, or digital object identifier, is an identifier assigned to a publication. The authors, journal, year, and citation count answer her tutor's questions, and the abstract shows whether the paper fits her topic. Because of the "when available" condition, she should not expect every detail for every paper.